Sessions in Claude Managed Agents (beta) are stateful resources, and their transcripts persist until the developer deletes them. Managed Agents is not eligible for zero data retention (ZDR). That status also holds for dynamic workflows, the feature that lets an agent write programs that run many agents in threads of a session. Self-hosted Managed Agents under Legacy ZDR is the stated exception to the ineligibility.